Directory management and Claude Design Admin are two admin permissions in Claude Enterprise custom roles that exist only at the Manage level, with no View option. Directory management lets a member submit and manage directory listings and view observability for listings the organization has published. Claude Design Admin lets a member publish design systems, set the organization's default design system, and delete design systems. Both apply only to members whose role is set to "Custom."